Finance at Yusuf's retail company closes its books by calendar month. It wants every employee's Claude Desktop allowance to refresh on the same date.

Claude Desktop can limit each user's tokens, separately from an LLM gateway's budget. In Claude Desktop 20.24353.0 or later, every user's token count can start over on the first of each month at 00:00 UTC. The order of steps matters:

1. Update the devices.
2. Set `inferenceTokenWindowPeriod` to `monthly`.
3. Set `inferenceTokenWindowHours` to `720`.

Yusuf's company uses a Claude apps gateway, which calls for one more check. A Claude apps gateway that doesn't know `inferenceTokenWindowPeriod` doesn't start with that key in its configuration. He confirms that his gateway knows the key before adding it there, and he tells staff that the reset follows UTC rather than store hours.